Hoping for more room to grow, the maker of a chess-commentary site spends all $200 USD of his Claude Ultra API credits every month and waits for a promotion to a higher usage tier. It doesn't come.

Linking a Claude Console organization to an eligible Max, Ultra, or Team plan raises it to at least the Start usage tier. At least the Build tier is granted only when monthly credits are over $200 USD. Ultra's credit is exactly $200 USD, so his guaranteed floor is Start. A Team plan with three Standard seats and two Premium seats receives $260 USD a month and would qualify for Build.

Apart from those floors, claiming the credits leaves the tier unchanged, and these included credits don't count toward moving to a higher tier.